Users of a spreadsheet assistant can record a macro in the middle of a chat and then ask Claude Fable 5.1 to run it. The macro did not exist when the conversation began. The current workaround opens a fresh conversation with a longer tool list, which throws away the reasoning so far.

Inserting the macro as a plain tool is no better. Under preserved thinking, the Claude API's prefix check requires the conversation before a replayed `thinking` block to be unchanged, and adding a plain tool invalidates earlier blocks with the pattern `tool_set_changed`.

The `inline-tools-2026-09-15` beta offers an append-only route. With that beta enabled, the assistant appends a `tool_addition` that carries the macro's definition. Because nothing earlier is rewritten, earlier thinking stays valid. The form depends on the beta, and the existing tools still need their text frozen for the life of the conversation.